Priya runs platform engineering at a logistics firm and keeps her infrastructure in Terraform. She wants her configuration to see which access groups exist in the company's Anthropic organization, without copying the list in by hand.

The Anthropic Terraform provider includes a data source for this, `anthropic_rbac_groups`. It returns the organization's access groups, called RBAC Groups, in a read-only attribute list named `items`:

```hcl
data "anthropic_rbac_groups" "all" {}
```

The groups are then available as `data.anthropic_rbac_groups.all.items`. To get the provider, her configuration uses `source = "anthropics/anthropic"`, the only official source address, and `terraform init` installs it from the Terraform Registry. The provider is in public beta, and Anthropic warns that breaking changes may require updates to her configuration.